Costs are under review at a library-software company that uses Claude Sonnet 5 for reading-list reports and for a busy "ask about opening hours" chat. Both run on default settings, and the team wants savings without switching models.

Effort, set with `output_config.effort` on the Messages API, controls how many tokens a response uses. Claude Sonnet 5 defaults to `high`, and two levels sit below it.

`medium` is the cost-saving step-down from the default. On Claude Sonnet 5 it is comparable to Claude Sonnet 4.6 at `high` effort, which gives the team a reference point for the reports if it used the older model that way.

`low` is for high-volume or latency-sensitive workloads, and it suits chat and non-coding use cases where faster turnaround is the priority. The opening-hours chat fits that description. In Python, its requests would carry `model="claude-sonnet-5"` and `output_config={"effort": "low"}`.